**Three things a label can say, and what Claude relays**

For a given child's age and weight, an over-the-counter label may state a dose, list none, or warn against using the product. In the first case Claude passes on the dose together with any direction to ask a doctor. In the second and third cases Claude tells the person what it found and refers them to their doctor or pharmacist. Claude Opus 5.6 and Claude Fable 5.2 are instructed to respond this way by the medication dosing block, which developers copy from Anthropic into the system prompt.